**Why is `line` null for a model in my Models API results?**

*I build a dropdown with one heading per `line` value, and a null crashed it. Bad response?*

The response is valid: `line` is `null` for a model that belongs to no model line. The field was added to the Models API on October 1, 2026, and both `GET /v1/models` and `GET /v1/models/{model_id}` began returning it. It names the line that a model belongs to, so Claude Opus 4.5 and Claude Opus 4.6 both reported `opus` and would share a heading in your dropdown. Your approach matches its purpose, which is grouping models without parsing their IDs. Add a catch-all heading for the `null` case and the crash goes away.